**Q: Am I right that Claude for Manufacturing uses different M3 calls for sales orders and for what actually shipped?**

You are. For Infor M3, the plugin reads sales orders with `OIS100MI_SearchHead_LimitedOutput`, the counterpart of Oracle NetSuite's `salesorder` record. Fields used include `OrderNumber`, `CustomerNumber`, `OrderDate` and `RequestedDeliveryDateAtDestination`.

Shipped lines take two other calls, which together match NetSuite's `itemfulfillment`:

- `MWS411MI_LstDelLnByOrd`
- `DRS100MI_LstShipment`

From these the plugin uses `DeliveryNumber`, `OrderNumber`, `OrderLineNumber`, `ItemNumber` and `TransactionQuantity`, plus the shipment's `DepartureDate` and `HighestShipmentStatus`.